**Reading or changing a single Workspace**

Changing an existing Workspace through the beta organization API on the Claude platform takes a `POST` request, and reading that Workspace takes a `GET` request. Both name their target by putting its ID at the end of the URL. These two operations, Update Workspace and Get Workspace, live at `/v1/organizations/workspaces/{workspace_id}`.

```
Update Workspace: POST /v1/organizations/workspaces/{workspace_id}
Get Workspace:    GET /v1/organizations/workspaces/{workspace_id}
```